**What should my backup step do when the file doesn't exist yet?**

*I call a backup function ahead of every command from Claude's text editor tool. On `create` there's often nothing to copy. How do I structure this in Python?*

Check for the file and return `None` when it is missing. This helper for `str_replace_based_edit_tool` handlers does that:

```python
import os
import shutil
import uuid

def backup_file(file_path, backup_dir):
    """Create a backup of a file before editing."""
    # Keep backup_dir outside the directories that Claude can edit
    backup_name = f"{uuid.uuid4()}-{os.path.basename(file_path)}"
    if os.path.exists(file_path):
        return shutil.copy(file_path, os.path.join(backup_dir, backup_name))
    return None
```

When `os.path.exists(file_path)` is true, the function copies the file into `backup_dir` and returns the result of `shutil.copy`. The copy's name is a value from `uuid.uuid4()`, a hyphen, and the original base name. Choose a `backup_dir` located outside the directories that Claude can edit.